The `thinking` field of the Messages API configures the reasoning that Claude does before answering, and its behavior depends on the model. Each Claude model has its own default, its own accepted values, and its own handling of each value. For example, `{"type": "disabled"}` turns thinking off only on models that accept it. This value is one that `claude-opus-5-6` takes:

```json
"thinking": {"type": "adaptive", "display": "summarized"}
```

Here `display` set to `"summarized"` fills each thinking block with a readable summary.